When several parts of a Rust program call the Claude API, they should share one client through clones instead of each building its own. How that first client is created depends on the key. To supply the API key explicitly, call `Client::new(key)`. Where guidance calls for a zero-argument client, the equivalent in the `anthropic` crate (the beta Rust SDK) is `Client::from_env()`.